**With EFS on, everything retained stays in our bucket automatically?**

*We linked a couple of older Google Cloud projects. I assumed enabling Enterprise Frontier Safeguards overrides whatever Google settings they had.*

Don't assume that. For a platform offering Enterprise Frontier Safeguards (EFS, in beta) on Claude models on Google Cloud, two Google settings, data retention and data sharing, have to be off for Claude models in every project you linked. If they aren't off in a project, Anthropic can retain that project's requests outside your bucket. Check them before enrolling.

Newly created projects need no action, as both settings begin off, but your older ones should be checked. One exception to changing them yourself: Cyber Verification Program users should talk to their Anthropic account team before altering either setting.